# Questions and Answers on How Claude Skills Run

The answers below follow the Claude Skills Cookbook, the guide in the `skills/` folder of Anthropic's anthropics/claude-cookbooks repository. Skills are organized packages of instructions, executable code and resources that give Claude specialized capabilities for specific tasks.

**Are Skills used outside the API?**
Yes. The cookbook says Skills power Claude's ability to create and edit documents directly in Claude.ai and in the desktop app, and it points to Anthropic's "Claude Creates Files" announcement as the place to see them in action.

**When does a skill load?**
Only when it is needed. The cookbook calls this its Progressive Disclosure Architecture and credits it with optimizing token usage.

**What turns Skills on in the API?**
The cookbook lists three required beta headers. The value `skills-2025-10-02` enables the Skills feature itself. Code execution for Skills is enabled by `code-execution-2025-08-25`. Downloading the files that get generated requires `files-api-2025-04-14`.

**Must a notebook user add these headers manually?**
No, the cookbook's notebooks set them automatically.

**What does the configuration look like in Python?**
The three values form one comma-separated string under the `anthropic-beta` key, which is passed through `default_headers` when the client is created:

```python
from anthropic import Anthropic

client = Anthropic(
    api_key="your-api-key",
    default_headers={
        "anthropic-beta": "code-execution-2025-08-25,files-api-2025-04-14,skills-2025-10-02"
    }
)
```